**Q: What do I build in Part 3 of the clinic project in Claude Academy's builder course?**

The Clinic Wait Time Project, Part 3 is the exercise in Lesson 7, "Discernment for user experience", of the course "AI Fluency for Builders". You begin by writing a design spec for your clinic app, the Clinic Wait Time Checker. The spec covers three areas: user flows, information hierarchy and interaction patterns. You then rebuild the app with AI against that spec. The order matters for the task as set: the spec is written first and the rebuild follows it. A critique of the result and a quick accessibility audit come afterwards.